# Case study: the web page that never appeared in the proxy log

An engineer runs a Claude Managed Agents environment with `config.type: "self_hosted"`, and all traffic from the sandbox container passes through a logging proxy. During one session the agent downloads a package with a bash command and reads a library's changelog with `web_fetch`. The proxy log shows the package download and has no entry for the changelog.

The log is correct. Bash commands, file operations and code run inside the self-hosted container, so their network egress is in the engineer's environment. `web_search` and `web_fetch` are the exception. They execute on Anthropic's servers for `cloud` and `self_hosted` environments alike, so the fetch never passed through the container.

The engineer's first idea is to add a network rule to the environment. No field exists for it: `{"type": "self_hosted"}` is the entire config, and pools, capacity and networking are handled on the engineer's own infrastructure. A stricter proxy rule would limit bash downloads and leave the web tools untouched.

The controls for the two web tools are in the agent toolset:

- turn `web_search` or `web_fetch` off
- restrict them with `allowed_domains`
- restrict them with `blocked_domains`

The case also shows what self-hosting is suited for. It keeps filesystem contents and the sandbox's network egress in your environment when tools must run in your container. Tool inputs and outputs still go to Anthropic so that the model can see results, which includes the text that the package download printed to the terminal.